**Q: What is "Richpanel AI" in the Claude marketplace?**

Richpanel AI is a Claude marketplace listing for a connector that lets you run your Richpanel helpdesk and AI support agent from Claude. Richpanel is a customer support product that describes itself as an AI-native helpdesk, where AI agents resolve customer conversations and human staff handle the exceptions. Through the connector, you can review why Richpanel's AI acted as it did on a conversation, pull support reports, get a ranked list of what to fix next, and edit the AI's instructions in a private draft. The listing names 21 tools, among them `get_conversation`, `send_message` and `query_analytics`.